Teams at financial institutions planning an agent project may want to know how long it takes, how to structure the team, and how agents fit the systems they already run. Realistic timelines, team structures and step-by-step blueprints for Claude agents in Amazon Bedrock that work within existing systems are all part of Anthropic's financial services guide to building autonomous AI agents. Alongside them are stories from Verisk and NBIM and an account of uses such as fraud detection and customer service.